Picking the lower Claude model tier does not ensure the lower per-run cost. One program ran the top tier at low effort twice and compared it with a single draw of the mid tier at medium effort. The top tier solved more cases in both draws, landing once below the mid tier's cost (about 0.8×) and once above it (about 1.5×). The result is evidence of overlapping cost bands between adjacent tiers; re-measure on the app's own eval.